A contractor runs two group chats. In the small one with his estimator, he wants the assistant to handle everything posted. In the large jobsite chat, only two people should be able to call on it.

In the iMessage channel plugin for Claude Code, `/imessage:access group add` takes a flag for each case. Groups are named by chat GUID, the quoted identifier below.

```
/imessage:access group add "iMessage;+;chat123456789012345678" --no-mention
/imessage:access group add "iMessage;+;chat123456789012345678" --allow +15551234567,friend@icloud.com
```

`--no-mention` processes every message in the group. Without it, the default `requireMention: true` means only a `mentionPatterns` regex match triggers the assistant. `--allow addr1,addr2` restricts which members can trigger it, using a comma-separated list of phone numbers or Apple ID emails. The contractor uses the first form with the small chat's GUID and the second with the jobsite chat's GUID.